**knock-lifecycle-opportunities**

knock-lifecycle-opportunities is a skill in the Knock plugin for Claude, a plugin for building notifications with Knock. It scans a product codebase for activation, engagement and retention moments, and it recommends lifecycle messaging opportunities. The plugin's claude.com marketplace listing says to use the skill when finding candidates for onboarding, churn, trial or habit-forming notifications.